An application may attach its whole tool list to each Claude API request even though a given request uses only part of it. To see whether that is happening, a reviewer reads the code that assembles requests, tallies the schema tokens, and asks if all the tools are needed every time. This is the tools check, one step in estimating an application's cost profile from code.